**Q: I work with energy data a lot. What do the timeseries in the Energy Aspects connector for Claude cover, and can I look at an earlier release of the numbers?**

The timeseries library in the Energy Aspects connector covers five areas: supply, demand, inventories, flows, and prices. On your second question, yes: the library includes point-in-time queries against historical releases, so a query can be aimed at a past release of the data. These quantitative timeseries are one of the connector's three content types, alongside in-depth research publications and EA Live posts, which are intraday market commentary from analysts. The connector as a whole addresses oil, gas, power, and related markets.